**`MessageContentParam` and `BetaMessageContentParam` in C# (Claude API SDK v13)**

`MessageContentParam` is the v13 name of the class that holds a message's `Content` in the C# `Anthropic` package, which moved to Claude API version `2026-10-21` in 13.0.0. Version 12 called it `MessageParamContent`. The beta class followed the same word swap, from `BetaMessageParamContent` to `BetaMessageContentParam`. System messages use a separate content class of their own. Two beta properties also became role-specific in this release: `ClearAt` and `OutputConfig` are defined on `BetaSystemMessageParam` and on no other message class.